`load_test_mode` is an opt-in block in the Claude apps gateway config, added in Claude Code 2.1.283. With it, the gateway builds and signs requests but does not send them upstream, and clients get a canned reply, so a deployment can be load tested. The gateway gained a second feature in that version: `mantle`, an upstream provider for Amazon Bedrock's Mantle endpoint.